**Admission and accord-and-satisfaction risk in /demand-intake**

The `/demand-intake` skill in Anthropic's claude-for-legal repository ends its strategic block with question 14, on admission and accord-and-satisfaction risk. It checks whether the counterparty could later characterize anything in the demand letter as an admission of fact or liability. It also checks whether the demand risks inadvertently satisfying, or purporting to accept, a separate claim. The skill's example of accord and satisfaction is that cashing a check marked "payment in full" can end a disputed debt.